Repeating a sign-in with the `ant` CLI for the Claude API lands you in the same organization and workspace as before. The reason is that every sign-in is saved under a profile, which holds on to those two settings. A developer who needs another workspace or organization can edit the profile's setting and sign in once more. The alternative is a separate profile: `ant auth login --profile work` signs in under `work` and creates that profile if it is missing.